**Compacting after a finished stage of work**

An agent that works in stages might prefer its conversation to be summarized once a stage is complete, whatever the token count is at that point. A fixed threshold does not express that choice. The tool runners of the Claude TypeScript and Ruby SDKs each have a method that leaves the timing of compaction to the program: TypeScript code calls `runner.compactBeforeNextTurn()`, and Ruby code calls `#compact_before_next_turn` on the runner.